**Q: A colleague mentioned that Claude Academy has something for researchers. What is it, how long does it take, and do I get a certificate for my CV?**

Your colleague likely means AI Fluency for Scientists, a Claude Academy course that is currently in beta. It is a structured program that teaches scientists how to approach their work in an AI-fluent way. The course contains 40 lessons, and working through all of them takes about 3 hours. It does not award a completion badge, so finishing it will not give you a badge to list on your CV.